**I figured we could work out later when the supplier was found at fault. Does root-cause-capa really need to log that moment?**

It does, because the skill calls that stamp easy to omit and impossible to reconstruct afterwards. In the Claude for Manufacturing plugin, Chain 5 (supplier escape to alternate source) measures three points: escape detected, then supplier-caused determination, then RFQ (request for quote) issued. The root-cause-capa skill stamps the middle one, `determination_made_at`, at the moment the supplier-caused flag is raised for approval. Without it, investigation time and the sourcing handoff collapse into one undifferentiated number, which the skill says would hide the half the plugin actually moves.